**Using the MCP connector with tool search. I'd like to choose on-demand loading tool by tool for one server, and all at once for another. Is either supported?**

Both are, and both settings live on the `mcp_toolset` entry. When tools reach the Claude API from MCP servers through the MCP connector, you don't put `defer_loading` on individual tool definitions. (`defer_loading` is the flag that holds a tool out of the context window until Claude discovers it with the tool search tool.)

For the server that you want handled as a whole, set `defer_loading` once in the entry's `default_config`. For the server where you want to decide per tool, set `defer_loading` in the entry's `configs`.